`claude-opus-5` is the Claude API model ID for Claude Opus 5, which launched on July 24, 2026. Its lifecycle status reads Active (legacy). Requests to it still work, but it is no longer the newest model in the Opus line. That position belongs to Claude Opus 5.6, and developers who still call `claude-opus-5` should consider migrating to Claude Opus 5.6.